# FAQ: What Happens to My Open SEP During the MCP Release-Cycle Transition?

SEP-3398, created 2026-09-17 and accepted 2026-10-14, puts Model Context Protocol (MCP) specification releases on a recurring calendar. These answers are for authors whose Specification Enhancement Proposal (SEP) was already open as an upstream pull request (PR).

**Must I close my PR and refile it in a Working Group repository?**
No. An existing upstream SEP PR stays valid with its number, its discussion, and any decisions already completed.

**Is there anything I have to do?**
Yes. Before its next formal review, the proposal needs sponsorship from either a Working Group or the Core Maintainer group, and it has to enter the SEP review queue.

**My SEP was already accepted. Is it voted on again?**
It keeps its acceptance, though it still has to meet the release-readiness requirements.

**Which release comes first?**
SEP-3398 proposes that the release once targeted for December 2026 move to March 30, 2027, the last Tuesday of that month, subject to confirmation in the transition calendar. It records July 28, 2026 as the last specification release, and the first cycle relies on planning finished in August 2026.

**Who publishes the dates?**
Core Maintainers choose the first primary and secondary release managers within two weeks of adoption. Those two publish the transition calendar, the review meetings, and the exact freeze, beta, and release deadlines.

**When can my proposal be reviewed?**
The first Core Maintainer review window opens when the process becomes operational. It closes at the soft freeze calculated for the March release, the cutoff by which included SEPs must be Final and merged. A meeting is scheduled only if it leaves room for the full agenda lead time and the full voting period.